An address, a place, a set of coordinates or a distance could be drawn from a model's memory or from a live data service. The second option is what the Mapbox connector for Claude offers: its marketplace listing states that these details "come from live Mapbox data instead of the model's memory." The listing's own label for this point is "Location answers you can trust."